**A tool name the dispatcher doesn't handle**

A smart-greenhouse controller routes Claude's tool calls by name. After a refactor, one name has no matching handler, and the dispatcher skips that call silently.

An async tool loop on the Claude Messages API, which runs slow tools in the background, stores a response only when each of its calls has a result. Skipping is therefore not an option. Anthropic's Python example answers an unrecognized name with a failed result in the fallback branch of its `match call.name:` statement:

```python
case _:
    first_results.append(
        {
            "type": "tool_result",
            "tool_use_id": call.id,
            "content": f"Unknown tool: {call.name}",
            "status": "failed",
        }
    )
```

`first_results` is the list of initial answers to the response's calls. The content names the tool, and `"status": "failed"` marks the outcome. This result is sent with the other answers, and the loop carries on. Async tools require a supporting model; the example uses `claude-opus-5-6`.